A "Where is my order?" conversation, a partial shipment, an unfulfilled order, missing tracking or a missing order number are all cases named for one skill in Shopify Customer Support by Chatway, a plugin for Claude that cannot directly access live orders. The skill deals with order, shipping and refund questions about Shopify inside Chatway, and it is called `chatway-shopify-orders`.